The Capability Probe Snippet in the Zoom Apps SDK preflight runbook (partner-built Zoom plugin, anthropics/knowledge-work-plugins) is meant to run early in app startup so that a Zoom App avoids calling unavailable APIs. It imports `zoomSdk` from `@zoom/appssdk`, awaits `zoomSdk.config` with five capabilities, logs the running context and supported APIs, and warns if `authorize` is not among them.

```javascript
import zoomSdk from '@zoom/appssdk';

async function probeSdk() {
  const config = await zoomSdk.config({
    capabilities: [
      'getSupportedJsApis',
      'getRunningContext',
      'authorize',
      'openUrl',
      'shareApp',
    ],
  });

  console.log('runningContext:', config.runningContext);
  console.log('supportedApis:', config.supportedApis || []);

  const supported = new Set(config.supportedApis || []);
  if (!supported.has('authorize')) {
    console.warn('authorize API unavailable in this context/capability set');
  }
}
```